The "Example Playground" is an area placed at the bottom of each lesson in the Bedrock Edition of Anthropic's Prompt Engineering Interactive Tutorial, a course in the anthropics/courses GitHub repository. In it, learners are free to experiment with the examples that the lesson presented. By editing a prompt there, they can see for themselves how changing prompts can change Claude's responses.